About 2.5M Unicode characters, or roughly 555k words, is what 1M tokens amounts to on the current Claude tokenizer. The older rule of thumb, around 750k words per 1M tokens, applies only to models that came before Claude Opus 4.7, which introduced this tokenizer. A verified organization can use the newer figures to size prompts for Claude Mythos 5.2, whose context window is 1M tokens. That model reads text and images, and its responses are text only.